**Q: Several keys in my Claude Admin API output show `expires_at` as null. Does that mean they've already lapsed, or is data missing?**

Neither is the case. Every API key that the Admin API returns includes `expires_at`, which tells you when that key expires. A `null` there means the key has no expiration. Keys with an expiration carry a value in the field.

Code that sorts or compares expiry values should handle the empty case separately. With the Python SDK, where JSON `null` arrives as `None`, you can split the two groups like this:

```python
client = anthropic.Anthropic()

for api_key in client.organization.api_keys.list(limit=10, status="active"):
    if api_key.expires_at is None:
        print(f"{api_key.name}: no expiration")
    else:
        print(f"{api_key.name}: expires {api_key.expires_at}")
```

The loop fetches additional pages automatically, so `limit` sets only the page size.